# Code review: a workflow run summary in Python

This script calls the List Events endpoint of the Claude Managed Agents beta API over HTTP and summarizes workflow runs, the background jobs that a session's agent starts.

```python
import os
import requests

session_id = os.environ["SESSION_ID"]
url = f"https://api.anthropic.com/v1/sessions/{session_id}/events"
headers = {
    "anthropic-version": "2026-10-21",
    "anthropic-beta": "managed-agents-2026-04-01",
    "Authorization": f"Bearer {os.environ['ANTHROPIC_API_KEY']}",
}
body = requests.get(url, headers=headers).json()

for e in body["data"]:
    if e["type"] == "workflow_run.phase_ended":
        print("phase done", e["workflow_run_phase_id"])
    elif e["type"] == "workflow_run.error":
        print("failed run", e["workflow_run_id"][:8])
    elif e["type"] == "workflow_run.status_ended":
        if e["result"]["type"] == "completed":
            print("success")
```

**Only one page is read.** The response's `next_page` cursor is ignored. Send it back as the `page` parameter until it is null:

```python
events, params = [], {}
while True:
    body = requests.get(url, headers=headers, params=params).json()
    events += body.get("data", [])
    if not body.get("next_page"):
        break
    params = {"page": body["next_page"]}
```

**"phase done" overstates the event.** A `workflow_run.phase_ended` is emitted once for each `workflow_run.phase_started`, either because the plan left the phase or because the end of the run closed it. It reveals neither whether the phase's work was finished nor why the plan left. Print "phase closed" instead.

**The slice can crash.** On `workflow_run.error`, `workflow_run_id` is `null` when the error kept a run from being created, and slicing `None` raises an exception. Also expect a run that ends in `error` to repeat the same `error` on its later `workflow_run.status_ended`.

**"success" is not what `completed` means.** That result says the plan, a program the agent wrote, ran to its end. Whether the work succeeded needs a separate check.